Approve by hand only proposals the ledger marks `recommend_approve`, and give the others a rejection reason the agent can use. Changes made at the OpenShell gateway take effect immediately and unproved: `openshell rule approve` is logged as a grant, while `openshell policy update` leaves no record. The check comes at the session's next work item, when an over-limit sandbox is replaced and an undecidable one is denied a worker until someone removes the rule or deletes the sandbox. In the openshell-policy quickstart of anthropics/claude-quickstarts, the signed ceiling constrains agentpolicy and not the gateway.